**One after another is unlimited, side by side is capped**

A Claude Managed Agents session (beta) may start any number of workflow runs (executions of agent-written programs) across its life. The constraint is on how many are open together, which defaults to 10, and a run that has gone idle still counts. Trying for one more fails in two places: the agent sees an error on its tool call, and the client gets a `workflow_run.error` event with `error.type` set to `max_workflow_runs_error`.